**Every request through the gateway returns a 500**

When Claude Code reaches the API through an LLM gateway set in `ANTHROPIC_BASE_URL` and each request ends in a 5xx server error, check what the gateway and the service upstream of it accept. They have to take `defer_loading` fields on tools, `tool_reference` blocks and the enabling `anthropic-beta` header, all of which Claude Code sends by default. Versions older than v2.1.304 left this off behind a gateway unless `ENABLE_TOOL_SEARCH` switched it on. The feature these fields belong to is tool search.